The `tres-request-skill-update` skill in the TRES Finance plugin for Claude Code sends an excerpt of the conversation along with the user's feedback. Before submission, at the preview stage in Step 4, the skill tells Claude to show the user that conversation excerpt in addition to the composed feedback. The skill's stated reason is that this "gives them informed visibility into what leaves their machine."